**I remember a colleague removing cloud sessions through the Compliance API, so there must be a delete call for sessions. Where is it?**

There isn't one. The Compliance API session endpoints, which are available to Claude Enterprise organizations, are read-only in both families. You can list sessions and retrieve their transcripts, but you can't delete a local session (one that ran on a user's machine) or a remote session through them.

What your colleague saw may have been a side effect of a different operation. Deleting a project in the new projects experience through the Compliance API also deletes that project's remote sessions. Once that happens, the remote session endpoints stop returning those sessions and the transcripts aren't recoverable through the API, so export what you need before deleting such a project.